A penetration-testing notebook keeps its own chat history. To tidy up, it strips blank reasoning entries, rewrites old turns, and reads the reply text as soon as it arrives. Its developer is moving it from Claude Mythos 5.1 to Claude Mythos 5.2.

All three habits need to change. Send `thinking` blocks back unchanged on every turn, empty ones included. When a response has `stop_reason: "refusal"`, read `stop_details.category` before the response content.

Rewriting old turns matters because Claude Mythos 5.2 returns a 400 error when a request fails the prefix check, which detects edits to `system`, `tools` or earlier messages. Since this code builds the `messages` array itself, test it against `claude-mythos-5-2`, fix each `prefix_binding_mismatch` entry that the test reports, and only ever append to the history. Append-only history keeps the prompt cache warm too.